An old point-of-sale program needs modernizing, and its maintainer wants an agent to see the project with its folders intact. The repository holds about 800 files, and the plan was to hand over all of them individually.

Claude Managed Agents (beta, header `managed-agents-2026-04-01`) supports a maximum of 500 files for each session, so 800 separate mounts exceed the limit. Within it, several files are mounted by listing one entry per file in the `resources` array, each with its own `file_id` from a Files API upload and its own `mount_path`. In Python:

```python
resources = [
    {"type": "file", "file_id": "file_abc123", "mount_path": "/data.csv"},
    {"type": "file", "file_id": "file_def456", "mount_path": "/config.json"},
    {"type": "file", "file_id": "file_ghi789", "mount_path": "/src/main.py"},
]
```

Nested paths such as `/src/main.py` work, and parent directories are created automatically. The agent can also extract `.zip` or `.tar.gz` archives using bash.